The `created_by` field of a `BetaAPIKey` object in the Claude API's beta organization endpoints identifies the actor that created the API key. It has an `id` string and a `type` of `"service_account"` or `"user"`:

```json
"created_by": {
  "id": "user_01WxYzAbCdEfGhJkMnPqRsTu",
  "type": "user"
}
```

The field is `null` when the creator is not recorded, which applies to legacy, workload-identity-federated or system-created keys.